**Questions and answers on using the Zoom plugin's Video Management reference**

*What is `references/video-management.md`?*
It is a reference file in the rest-api skill of the Zoom plugin, a partner-built Claude plugin in Anthropic's knowledge-work-plugins GitHub repository. It inventories the endpoints of the Zoom Video Management API and mirrors the official Zoom API Hub OpenAPI document.

*Where do its methods and paths come from?*
They are generated from the `paths` object of the official Zoom API Hub document.

*What kind of question does it answer?*
The file is meant for endpoint discovery and inventory. Someone asking how to upload a file for video management finds POST `/video_management/files`, operation ID `uploadVODtFile`, which is the sole entry under the files tag. Someone asking how to list every video finds GET `/video_management/videos`, operation ID `ListAllVideos`, under the Videos tag.

*Can path names be copied from the skill's examples instead?*
The reference says to use the `../examples/` directory for orchestration patterns and not as the canonical source of path names.

*Does it give the scopes that each call needs?*
Its endpoint tables have four columns, for method, endpoint, summary and operation ID, and scopes are not among them. The file notes that Zoom scope names are defined per operation and are frequently granular, and it directs developers to check the Zoom API Hub operation page for the exact scopes before implementation. A developer planning to call both `uploadVODtFile` and `ListAllVideos` would look up each operation's page separately.